**The first message on an MCP listen stream over HTTP**

Before any tool, prompt or resource notification can appear on an HTTP subscription stream in the Model Context Protocol, the server has to confirm the subscription. The sequence starts when the client issues a `POST` carrying its `subscriptions/listen` request. The response stays open as a Server-Sent Events stream marked `Content-Type: text/event-stream`, and nothing may precede the confirmation among its JSON-RPC messages. That mandatory opening message is the `SubscriptionsAcknowledgedNotification`. This behavior was accepted in SEP-2575 (created 2025-06-18), which does not reflect later protocol changes; those are in the current specification.